Verified digests are what a Claude Enterprise MCP tunnel stack gets deployed by. Once cosign has verified the Helm chart, `tunnel-gateway` and `tunnel-client`, you carry those same `sha256:` values into the later steps. In the Docker Compose `.env` file they replace the image placeholders:

```bash
PROXY_IMAGE=us-docker.pkg.dev/anthropic-public-registry/images/tunnel-gateway@<gateway-digest>
TUNNEL_CLIENT_IMAGE=us-docker.pkg.dev/anthropic-public-registry/images/tunnel-client@<client-digest>
```

To use a private registry, copy the verified release to it.